**A swap function that guards the history**

The swap step of background compaction (a Messages API beta on select models, header `compact-2026-09-04`) replaces the summarized messages with the returned compaction block. It acts only when `stop_reason` is `"compaction"`. A response without a block changes nothing in the application's message history, the same rule that the ordinary compaction loop follows. In this Python function, `sent` is the number of messages the compaction request held.

```python
def swap_in(history, summary, sent):
    if summary.stop_reason == "compaction":
        history[:sent] = [{"role": "assistant", "content": summary.content}]
```